# Questions and Answers on Anthropic's knowledge-work Engineering Plugin

**Where does it run?**
The engineering plugin in the anthropics/knowledge-work-plugins GitHub repository was primarily designed for Cowork, Anthropic's agentic desktop application. It works in Claude Code as well.

**What is it for?**
It is a software engineering plugin that helps with standups, code review, architecture decisions, incident response, debugging and technical documentation.

**How is it installed?**
Installation takes two commands, run in this order. The first adds the repository as a marketplace, and the second installs the plugin from it.

```bash
claude plugin marketplace add anthropics/knowledge-work-plugins
claude plugin install engineering@knowledge-work-plugins
```

**Can it be personalized?**
Yes, through a local settings file at `engineering/.claude/settings.local.json`. The example file has seven fields: `name`, `title`, `team`, `company`, `techStack`, `defaultBranch` and `deployProcess`. In that example, `defaultBranch` is set to `"main"` and `deployProcess` to `"canary"`.

**What happens without a settings file?**
The plugin asks for that information interactively when it has not been configured.

**Does it cover technical debt, testing and docs?**
Three of its skills, which are pieces of domain knowledge Claude uses automatically when relevant, address these. With `tech-debt`, debt is identified, categorized and prioritized, and a remediation plan is built. With `testing-strategy`, Claude designs unit, integration and e2e (end-to-end) coverage and creates test plans. With `documentation`, it writes and maintains READMEs, API docs, runbooks and onboarding guides.